Each morning, an operations lead named Hana asks her team's assistant for yesterday's sales, the open ticket count and the delivery backlog. The three figures come from three different functions, and none needs another's result. The assistant, built on Claude with Amazon Bedrock, fetches them one after another, and she asks her developer whether that can be improved.

This workload suits the batch tool pattern, which is particularly useful when multiple independent operations can be executed simultaneously. A batch tool is a developer-defined tool that invokes several other tools. It greatly increases the chances of Claude making multiple tool calls in one message, which some versions of Claude do less often than expected. In such workflows it can significantly improve tool-calling efficiency.

Her developer adds a `batch_tool` specification with an `invocations` array, each item holding a `name` and JSON-encoded `arguments`, plus a function that runs each invocation and collects the results.